**New release won't come up. Roll back immediately?**

*This is self-hosted Claude Managed Agents, moving to 0.20.0. My instinct is to revert first and investigate later.*

Troubleshoot the upgrade first. That is the initial step in both failure cases: the new release doesn't start, or it starts but the agent in your test session can't run a command. Rolling back is the fallback for when you can't fix the cause.

A rollback can also cost you data. This upgrade includes a migration, a change to the database schema that can't be undone, so rolling back might require restoring your backup. A restore loses everything written after that backup was made. Keep the old archive, images and settings available in case you do need to go back.